# The design-playground template of the Playground plugin

The Playground plugin, kept in the GitHub repository anthropics/claude-plugins-official, creates playgrounds: self-contained HTML files in which a user adjusts controls, watches a live preview, and copies a generated prompt back into Claude. Its playground skill ships several templates, and the one named design-playground covers visual design decisions. That scope takes in components, layouts, spacing, color, typography, animation and responsive behavior.

The template divides the page into two columns. Controls sit on the left in five groups: Spacing, Color, Typography, Shadow/Border and Interaction. The upper right holds a live preview of the component or layout, rendered either in a mock page or in an isolated card. Beneath the preview is the prompt output, together with a "Copy Prompt" button.

Two instructions govern the right-hand column. For the preview, Claude is told to show it on both light and dark backgrounds if that is relevant, and to include a context toggle. For the prompt output, Claude is told to frame it as a direction to a developer, not a spec sheet. The template's sample prompt opens by asking for a card that feels "soft and elevated", gives concrete values for border-radius, padding and box-shadow, and ends by describing what happens on hover. The copied text therefore carries the intended feel as well as the numbers.